**Q: We have a few thousand people on Claude Enterprise. Where do I even begin figuring out whose spend limit needs changing?**

Begin with spend data and look at limits second. The cost endpoint of the Usage and Cost Analytics API reports what your organization spent over a date range, and it can break that spend down by member. That report tells you which people deserve attention.

With that shortlist, switch to the Spend Limits API and call `GET /v1/organizations/spend_limits/effective`, which returns the spend limit that applies to each of those members. You can then compare spend with cap and decide whom to adjust. The Spend Limits API is available to Claude Enterprise organizations only; Claude Platform (Claude Console) organizations can't use it.